**Comparing the three Claude-powered features of Tines**

The workflow automation platform Tines has built Claude into three features, described in Anthropic's case study of the company. They differ in the model behind them and in the job that each does.

| Feature | Model | What it is | What it changes |
|---|---|---|---|
| Automatic Transform Mode | Claude Haiku | Complex data transformations without code | Removes the dependency on engineering resources for complex data manipulation |
| Workbench | Claude Sonnet | A universal AI copilot in a secure chat environment | Gives teams a conversational interface to Tines' full automation capabilities |
| Agents | Claude Sonnet | Fully or partially agentic workflows with reasoning and tool use | Reduces complex multi-step processes to single operations |

Automatic Transform Mode is the only one of the three that runs on Haiku. A user composes a sophisticated data manipulation by describing it in natural language, with no code to write.

Workbench and Agents share Sonnet but apply it differently. In Workbench, a team reaches all the connectivity and workflow power of Tines by chatting with the copilot. Agents, by contrast, can handle a workflow's logic dynamically during execution. Tines launched Agents in late June 2025 as a tier 1 product, its latest at the time of the case study. A workflow that uses Agents does not have to be agentic from end to end, since the feature supports partially agentic workflows as well as fully agentic ones.